Provenance tagging in the `/chronology` skill of Anthropic's litigation-legal plugin (repository anthropics/claude-for-legal) labels where a statement came from, and it extends beyond timeline entries. It reaches the Gaps section, the Key events section, the Theory tie lines, and any statute of limitations, tolling event, filing deadline, discovery cutoff or privilege determination. The skill's reasoning is that the timeline is sourced from documents, while these parts are legal analysis written from model knowledge unless sourced. A "key event" line that characterizes a fact's legal significance counts as analysis and needs a tag too.